**Will Ctrl+C undo my pod delete? The terminal shows `deleted` but the prompt never came back, and I'm nervous. It's a self-hosted Claude Managed Agents sandbox.**

Press it. Ctrl+C leaves the delete in effect. The pod's code may still be running, though, so continue with the procedure for a `Terminating` pod, starting at its third step, which ends the pod's processes. Use `${POD:-$SANDBOX}` as the name, where `POD` and `SANDBOX` are the pod and sandbox names that you looked up for the delete:

```bash
kubectl -n cma exec "${POD:-$SANDBOX}" -c worker -- \
  /bin/sh -c 'kill -KILL -1'
```

Then finish the remaining steps: check that the pod no longer shows `Terminating`, force-stop the session's work item (its queue entry), decide whether to power off the node, and revoke and replace credentials.